To avoid processing the same event twice after a dropped connection, a client of Claude Managed Agents needs to know which events it has already seen. It gets this knowledge by listing the session's past events and collecting their IDs before it reads anything live. Afterward, each incoming live event is compared with the collected IDs, and a match is skipped. This history-then-live order is the technique for reconnecting and tailing mid-session. Java developers build it from the beta event methods `client.beta().sessions().events().list(...)` and `client.beta().sessions().events().streamStreaming(...)`.